Natalia, a full-stack developer, began a Claude Code conversation in one working copy of her repository and wants to continue it from another. She also made a typo in her configuration while working in VS Code and has no idea whether her permission rules still apply.

Claude Code 2.1.94 helped on both counts. Her working copies are git worktrees, separate directories for the same repository. The release improved `--resume` to resume sessions from other worktrees of the same repository directly, where it previously printed a `cd` command. Natalia runs `claude --resume` from her current worktree to continue the session. In VS Code, 2.1.94 added a warning banner that appears when `settings.json` files fail to parse, so users know their permission rules are not being applied. The banner tells Natalia that a settings file needs fixing.